A video studio's technician holds Claude Desktop at a tested version and worries about the moments after launch, before the app has fetched its settings from the Enterprise Admin Console. She assumes that the old managed profile, the policy still deployed on each Mac, covers that gap.

It doesn't. Before the app downloads the console's configuration at launch, it applies what it kept of the last download, not the profile's values.

From Claude Desktop 7.37095.0, what the device keeps includes the console's **Block auto-updates** switch, if it was turned on, so updates stay blocked through that gap. If the switch was off, nothing from the console blocks updates before the download. To hold the version, she turns the switch on in the console; devices on 7.37095.0 or later keep it once they have downloaded that configuration.